IP Author, a patent search and analysis plugin for Claude, lets users inspect five kinds of application material: file wrappers, claims, citations, specifications and response arguments. Its listing in the Claude marketplace adds two further capabilities, which are comparing examiners and preparing downloadable research artifacts. The listing notes that results count as research support and are not legal opinions.